# Reading an upgrade ladder: four Claude model transitions

Cost per solved task is the total spent on a set of tasks divided by the number of tasks solved. It is the useful yardstick when moving a workload on the Claude Platform to a newer model, because it combines price, token use and success rate. Anthropic measured it for several Claude generations on 478 problems drawn from SWE-bench Pro, a coding benchmark. Models ran at their shipped defaults unless noted, and costs were priced the way a customer is billed. Scores on this subset are not comparable to the public leaderboard.

The transitions did not all follow one pattern.

**Same results for less money.** Claude Opus 4.8 solved the same share of tasks as Claude Opus 4.7, and each solved task cost 14% less.

**Better results for more money.** Claude Opus 5 solved 12 more points of tasks than Claude Opus 4.8, but each solved task cost 21% more. An upgrade therefore does not always reduce cost per solved task.

**More tokens at a lower price.** Claude Sonnet 5 uses more tokens per task than Claude Sonnet 4.6. It still came out cheaper, since its lower per-token price more than offsets those extra tokens.

A fourth comparison changes the effort level, the setting that trades cost for intelligence within a single model. With effort set to `low`, Claude Opus 5 beat Claude Opus 4.8 running at its default, for about 30% of Opus 4.8's cost per solved task. The same pair of models thus shows a 21% increase when both run at defaults and a large saving when the newer one runs at `low`.

A team evaluating an upgrade should test the new model on its own tasks at more than one effort level, because a default-to-default comparison alone would have hidden the cheaper Opus 5 configuration.